**Does a pending approval freeze the whole agent?**

*In our Claude Managed Agents setup, a reviewer signs off on certain tool calls, and I count on that approval to pause everything. I want to enable async tools on our new sessions. The pause still works, right?*

No. Async tools let the agent keep working while tool calls run, and with them an approval holds only its own call. The agent is free to continue with other work while your reviewer thinks. If all work must stop while a person decides, leave async tools off for those sessions. They are a good default for new Managed Agents sessions and deployments generally, but a full stop during human review is one of the cases where they don't fit.